A platform engineer has been told to get AI bug checks running on the team's GitHub projects by Friday, and the developers keep asking what they will need to change on their side. With Code Review in Claude Code, the setup falls to an admin and takes three steps: enable Code Review in the Claude Code settings, install the GitHub App, and select the repositories that should get reviews. Developers have nothing to configure. Once Code Review is enabled, reviews run automatically on new pull requests. The feature is generally available for Team and Enterprise plans, so the engineer should confirm the organization is on one of those before starting.